The claude-tag-data-viz graphing skill advises Claude to annotate a chart with what matters. Its examples are a deploy line, a threshold, the peak, and the anomaly the user asked about. The skill also sets a limit on the practice: "An annotation the reader did not need is clutter." This guidance is one of the defaults listed under the heading "Judgement, not flags".